**Immediate answers for slow and quick tools alike**

Neither a slow tool nor a quick one goes without an answer while background work proceeds in an async tool loop on the Claude Messages API. What differs is the kind of answer. Work that takes time is started and reported as in progress, through a `tool_result` with `"status": "running"`. Work that is instant is reported as done, whether or not the slow job has ended:

```python
{
    "type": "tool_result",
    "tool_use_id": call.id,
    "content": "api, web",
}
```

In Anthropic's Python example, that final result answers `list_packages`, and the running result answers `run_tests`.